**When IAM policies do not limit what a Console user sees (Claude Platform on AWS)**

Narrow IAM policies do not hide organization-wide usage, cost and rate limits from someone signed in to the Claude Console on Claude Platform on AWS. Some pages there bypass IAM action checks, and on those pages the Developer role sees these figures just as the Admin role does. The session itself is not confined to one workspace. Reserve the sign-in permission for principals allowed to view and act on the organization as a whole; that IAM action is `AssumeConsole`.